`source.built_in` and `source.custom` are the two nested attributes under `source` in the Anthropic Terraform provider's `anthropic_rbac_role` data source, and they differ in who controls the RBAC (role-based access control) Role. According to the schema, `source.built_in` marks a role that Anthropic provisions and that the organization's administrators cannot change or delete. `source.custom` marks a role that the organization's administrators can both change and delete.